A bike-rental company runs two Python services that call Claude: a damage-report summarizer and a newer route-suggestion bot. The platform lead is filling in an internal service catalog, and one column asks for the dated version of the Claude API each service talks to.

For the `anthropic` Python SDK, the major release number supplies the answer. SDK 1.x sends API version `2023-06-01`, and SDK 2.x sends `2026-10-21`. Running this in each service's environment shows which major release is installed:

```bash
python -c "import anthropic; print(anthropic.__version__)"
```

Suppose the summarizer prints a number starting with 1 and the route bot prints one starting with 2. The catalog entry for the first reads `2023-06-01`, and the entry for the second reads `2026-10-21`.